**Who can send email invitations to a Claude artifact**

Email invitations to a Claude artifact (beta on Pro, Max, Ultra, Team and Enterprise) can be sent by the artifact's owner. Team and Enterprise plans widen this: anyone who can edit the artifact can also invite people, and that includes editors who were themselves invited from outside your organization. Whenever someone other than the owner invites a person, or changes an invited person's access, the owner is notified.